**`groups` on a Claude apps gateway upstream**

`groups` is a list of identity provider (IdP) groups set on an upstream, an inference destination in `gateway.yaml`. Only developers who belong to a listed group reach that upstream, which lets the Claude apps gateway give each team its own. It requires Claude Code v2.1.314 or later on every gateway replica.

```yaml
upstreams:
  - name: bedrock-payments
    provider: bedrock
    region: us-east-1
    auth: {}
    groups: [payments-eng]
```